**Two practices for a better survey draft: an example and an uncertainty flag**

"Add an example to match" and "ask it to flag uncertainty" are two practices that improve an engagement survey draft from Claude Cowork. For the first, drop an example you like into the working folder, the local folder Claude reads from, and Claude matches its structure and voice. For the second, add "flag anything you're not confident about" to the prompt so that you know where to look first during review.